Mei oversees e-commerce for a cosmetics company that runs three separate online stores. Before she proposes any tool that links the company's numbers to Claude, she needs to know whether it can handle more than one storefront and whether it fits the services her team already uses.

The Claude marketplace listing for Polar Analytics answers both points in one line: "Supports multi-store setups and works with major e-commerce integrations." A multi-store setup is an arrangement like Mei's, where one business operates several stores. On the second point, the listing names Shopify, Meta, Google and Klaviyo, along with 45+ other data sources, as things Polar connects. Both statements come from Polar's listing for the plugin. Mei can compare the four named platforms with her team's own list, and can note in her proposal that Polar states support for several stores.